A text embedding is a representation of text in numerical form, and its value lies in letting you measure semantic similarity, meaning how close two pieces of text are in what they say. Developers use embeddings for tasks such as search, recommendations, and anomaly detection. On Claude Platform, Anthropic does not offer an embedding model of its own, so these numerical representations come from an embeddings provider such as Voyage AI by MongoDB.